**Q: Do I have to say exactly "build an MCP server" for Anthropic's `build-mcp-server` skill to kick in?**

No. That phrase is only one of the triggers listed in the description of the `build-mcp-server` skill, part of the mcp-server-dev plugin. The skill is also meant to be used when someone asks to "create an MCP", "make an MCP integration", "wrap an API for Claude", "expose tools to Claude" or "make an MCP app". Beyond those six quoted requests, it covers any conversation in which the user discusses building something with the Model Context Protocol (MCP). Two of the listed phrases don't contain the letters MCP at all, so asking to wrap an API for Claude falls within its scope.